**Searched the Claude Sonnet 5.6 specs and found prices, limits and cutoffs, but zero safety results. Does Anthropic not release those?**

Anthropic does release them, in a separate document. The safety evaluations and deployment decisions for Claude Sonnet 5.6 are recorded in a system card hosted on anthropic.com: https://www.anthropic.com/document/claude-opus-5-6-sonnet-5-6-system-card.

The address contains both `opus-5-6` and `sonnet-5-6`, so don't skip it on the assumption that it is the wrong link. It is the system card to open for Claude Sonnet 5.6 (`claude-sonnet-5-6`). Use the model's specifications for engineering figures such as the 1M-token context window or the $2 per million token input price, and use the system card when the question is how the model was evaluated for safety and what Anthropic decided about deploying it.